**Q: Our conversions fell and CPA went up, and one report won't explain it. Is there something in Windsor.ai for Search Ads for a longer investigation?**

Use the plugin's agent, `search-ads-analyst`. Its description calls it a search ads analyst for Windsor.ai and says to use it for multi-step work across Google Ads, Microsoft Ads (Bing Ads) and Yahoo! JAPAN Ads. The examples given for it match your situation: diagnosing a drop in conversions or a rise in CPA. It is the one agent included in the Windsor.ai for Search Ads plugin for Claude, which otherwise offers skills and slash commands such as `/campaign-report`.